**Claude Science desktop app on macOS: first launch**

The Claude Science desktop app, on a Mac where it is installed, opens from the Dock or the **Applications** folder. The first launch takes a few minutes while the app sets up its runtime and its starter Python and R environments. After that it opens a new tab in the default browser. If that tab never shows up, click **Claude Science** in the Dock. The app has closed, with access ending on December 16, 2026 (January 8, 2027 for Enterprise), and Claude Science is now in Claude.